**`actor_outside_organization` on artifact export activities**

`actor_outside_organization` is a boolean on the `claude_artifact_exported` activity in the Claude Compliance API activity feed (`GET /v1/compliance/activities`). An export activity is recorded in the organization of the artifact's owner, and this field is true when the person who exported belongs to a different organization than that one. Someone who was invited to the artifact by email is an example of such a person. The field is always present on the activity.